**`sessionStatusLine` in Claude Desktop**

`sessionStatusLine` is an object-type managed configuration key, labeled "Status line", that first shipped in Claude Desktop v4.4212.0 on 2026-10-29. The MDM key for plist or registry deployment has that name. In JSON for a local file or bootstrap remote configuration, the object is placed under `appearance` and carries a `command` string:

```json
{
  "appearance": {
    "sessionStatusLine": {
      "command": "<string>"
    }
  }
}
```